When two or more independent economic actors are accused of concerted action, a claim chart starts with the contract, combination or conspiracy itself. Four more elements follow: the restraint of trade is unreasonable (either per se illegal by category or under rule-of-reason analysis), interstate commerce is affected, there is antitrust injury, and there are damages. The claim-chart skill in Anthropic's claude-for-legal repository offers this five-part list as its baseline template, to be confirmed before mapping, for an agreement in restraint of trade under Sherman Act § 1.